**bioRxiv Connector for Claude: eight tools, and one of them searches by funder. Right?**

Right on both counts. The bioRxiv Connector, which gives Claude access to the bioRxiv and medRxiv preprint servers, provides eight tools, and `search_by_funder` is among them. The full set shown on its Claude marketplace listing is:

- `search_biorxiv_publications`
- `search_by_funder`
- `get_categories`
- `get_preprint`
- `search_published_articles`
- `search_publisher_articles`
- `search_preprints`
- `get_content_statistics`

Five of the names begin with `search_` and three begin with `get_`. Two are easy to confuse because they differ by a single letter: `search_published_articles` and `search_publisher_articles` are separate tools in the bioRxiv Connector.